**Thinking summary timing in Claude Opus 5.6**

A thinking summary from Claude Opus 5.6 reaches the client only once the reasoning it covers has ended. This matters for Messages API code migrated from Claude Opus 5.5, 5, 4.8, 4.7, 4.6, 4.5 or 4.1, or from Claude Sonnet 5.5 or Sonnet 5. An interface built to stream summaries has two options: indicate progress by some other means, or swap the summaries for thinking titles, a beta feature. If requests go through LiteLLM, or through any client that waits for text, the timeout should be raised.